**Where is a thinking budget still accepted?**

*I maintain a shared client that always sends `budget_tokens` inside `thinking`. As far as I know every Claude model takes it. Is that still so?*

No. On the Claude API, `budget_tokens` now falls into three groups:

- **Removed:** Claude Fable and Mythos 5, 5.1 and 5.2, Claude Opus 4.7 and later, and Claude Sonnet 5 and later. Sending it returns a 400 error.
- **Deprecated:** Claude Opus 4.6 and Claude Sonnet 4.6.
- **Still the way to enable thinking:** models older than those two, together with `"type": "enabled"`.

For the first two groups, your client should send adaptive thinking in the Messages API body in place of the budget:

```json
"thinking": {"type": "adaptive"}
```